When an agent built with Claude Managed Agents should have its model requests served from a particular geography, that choice goes on the agent itself. If one session needs a different geography, the developer supplies an override while creating that session. The setting behind both steps is `inference_geo`, the data residency control of Claude Platform: it is pinned in the agent's model configuration and overridden per session at session creation.